To see which Claude Tag Bundles an organization has, with the most recently created at the top, a caller sends `GET /v1/organizations/claude_tag/bundles` to Anthropic's beta organization API. A Bundle carries instructions along with Plugins, repository access, credentials and domains. The ordering field is `created_at`, and any Bundle that Claude Tag manages for itself is absent from the result. This endpoint is named List Bundles.